**What data is Pacific Community Ventures' lending model trained on? And do the other lenders it helps get a copy of the same model?**

The financial model at Pacific Community Ventures (PCV) uses a machine learning classifier trained only on data points from PCV's own lending history, Chief Data Officer Sachi Shenoy said in June 2026. The cohort of other community development financial institutions (CDFIs) that PCV is helping is building separate models. PCV helps those CDFIs create customized financial models, and each one is trained only on that CDFI's own historical data.